Building a chatbot for Zoom Team Chat can start from Python or Node.js, going by the official Zoom repositories that the partner-built Zoom plugin for Claude curates in Anthropic's `knowledge-work-plugins` repository. Python developers get a chatbot with threading in `chatbot-python-sample`. For Node.js there is a quickstart, `chatbot-nodejs-quickstart`, and a library, `node.js-chatbot`. A command-line tool for chatbots is published as `node.js-chatbot-cli`.